A note-taking web app assembles a user's notes into one block of text in memory. To get that text uploaded to Claude, the Ruby developer has been writing it to a temporary file, uploading the file, and removing it afterward.

The temporary file is unnecessary. The Claude Files API, which stores uploads for reference by ID, accepts in-memory content through the Anthropic Ruby SDK (1.64.0 or later, no beta header). The content goes into an `Anthropic::FilePart` together with a filename and a content type, and that object is the `file:` argument:

```ruby
file = client.files.upload(
  file: Anthropic::FilePart.new(content, filename: "notes.txt", content_type: "text/plain")
)
```

In this code `content` holds the assembled notes, `filename:` supplies a name for data that has no path, and `file.id` identifies the result.